CIMD (Client ID Metadata Document) support places four responsibilities on an MCP server, according to Anthropic's `build-mcp-server` skill. First, the server serves OAuth Authorization Server Metadata (RFC 8414) at `/.well-known/oauth-authorization-server` with `client_id_metadata_document_supported: true`. Second, it serves an MCP protected-resource metadata document that points at that metadata. Third, at authorize time it fetches the `client_id` as an HTTPS URL, validates the client metadata returned and proceeds. Fourth, it validates bearer tokens on incoming `/mcp` requests.